The investment-proposal skill is a SKILL.md instruction file inside the meeting-prep-agent plugin of Anthropic's GitHub repository anthropics/financial-services, at `plugins/agent-plugins/meeting-prep-agent/skills/investment-proposal/SKILL.md`. It creates professional investment proposals for prospective clients. Each proposal covers four things: the firm's approach, the proposed allocation, the expected outcomes and the fee structure. The skill is meant for use when pitching new clients or when presenting a new investment strategy.